**A user told me "Auto mode did something weird." How can I work out what actually happened?**

Collect a diagnostic report from their Claude Desktop. On an LLM gateway deployment, the model provider normally returns a verdict on Claude's actions in Auto mode, and a missing verdict can surface as a card or notice, no message, blocked actions, or failed turns. To tell which one they hit, have the user:

1. Select **Continue** on any card that offers it.
2. Immediately open **Help > Troubleshooting > Generate Diagnostic Report**.
3. Select **Export to file**.

The report has one gap. A Code session on an SSH host doesn't write its Auto mode lines to it, so you won't find those lines for such a session.